A rotation job that has run against the same saved credential ID may one day get `404` back from the Claude Tag API, the beta interface offered only to Claude Enterprise organizations. One cause is that someone replaced the secret in claude.ai, which retires the previous ID and assigns another. The job concerns a credential in a Claude Tag Bundle, where secrets are kept for services that Claude works with from Slack. To find the current ID, list that Bundle's credentials, then use the new value in later requests.